**What is the Hive plugin I keep seeing in the Claude marketplace?**

Hive is a plugin listed in the Claude marketplace at claude.com/marketplace/plugins/hive. Its listing sums up the purpose in one line: "Manage projects, tasks, approvals, resources, and customer work in Hive." In practice, the plugin connects Claude to your Hive workspace, and Claude can then find and update the records kept there. The five areas named in that summary are projects, tasks, approvals, resources and customer work, so the plugin reaches past task tracking into sign-offs, resourcing and work done for customers. The marketplace page has an "Add to Claude" link for adding it.